**When the saving is mostly the cache-read price**

An upgrade on the Claude Platform can save money mainly because reading from the prompt cache got cheaper. That was so at the frontier tier in Anthropic's SWE-bench Pro upgrade measurements over 478 coding problems, where a lower price for cache reads (prompt tokens reused from the cache) accounted for most of the saving recorded for Claude Fable 5.1. The Opus line's price change points the same way: token prices fell from Claude Opus 5 to Claude Opus 5.5, with cache reads falling the most.